# Briefing: How the inventory-planner Skill Guards an Owner's Cash

**Subject.** Anthropic's small-business plugin, kept in the GitHub repository anthropics/knowledge-work-plugins, includes an inventory-planner skill. The file `reference/gotchas.md` sets out nine mistakes for it to avoid, each paired with a reason and with bad and good examples. Inventory errors, it says, are slow and expensive, surfacing as a missed sale or a shelf nobody touches for two years. Three of the nine are summarized here.

**Stale reorder points.** A reorder point is a stored stock level that prompts a new order. One set years ago in an ERP such as NetSuite may call for buying an item that sold nothing in 28 days, and following it ties up working capital in stock that does not sell. The skill's rule is that zero sales in 28 days means stop buying. Its good example:

```
Zero units sold in 28 days. The stored reorder point says 24 — that is stale.
Not a reorder. Six units, USD 340 tied up. Worth clearing.
```

**Invented seasonality.** A seasonal multiplier gets used to buy real stock, yet one computed from nine months of history cannot be told apart later from one computed from three years. The bad example reports "June factor: 1.6x (computed)" from 120 days of data containing no June. When the month is missing, Claude is told to say it cannot compute a season and to ask the owner roughly how much heavier that month is.

**Units without dollars.** A buy list of quantities with no cost column gives the owner nothing to decide, because owners decide about cash. The skill requires every line costed, every vendor subtotaled, and the total stated before Claude asks for approval.